A two-person team building a podcast search tool wants Anthropic to notify its server about organization problems. The receiver currently listens at a bare IP address on port 8443, and the plan is to register that one address twice, once for key alerts and once for storage alerts.

Organization webhooks (beta, Claude API, header value `webhooks-2026-10-07`) deliver such events, but the endpoint's `url` has rules that this plan breaks. It must use HTTPS on port 443. Its host must be a public domain name, so an IP address won't do. An address like `https://example.com/anthropic-webhooks` fits.

The double registration fails a further rule: two enabled organization webhook endpoints in one organization can't have the same URL. The team can create one endpoint under `/v1/organizations/webhooks` whose `enabled_events` lists both groups, such as `external_key.failed` and `external_storage.failed`, or give each endpoint its own URL.